Nadia maintains a long configuration parser and likes to point her coding assistant straight at a file by typing its name into the prompt. With an early build, the assistant seemed to see only the top of the file, and its answers ignored functions further down.

The cause was a truncation limit in Claude Code, Anthropic's agentic coding tool for the terminal. An @-mention is a reference to a file written into the prompt with the `@` sign, and mentioned files used to be cut off at 100 lines. Claude Code 1.0.53 updated that truncation from 100 lines to 2000 lines. On 1.0.53, Nadia's 900-line parser fits under the limit. The release raised the limit rather than removing it, so a file longer than 2000 lines was still truncated in that version.